**Q: How do I save a login for Claude's cloud browser, and does it work for any site?**

Select "Save for next time" when you sign in to a site during one of Claude's browser tasks. That stores the login so the cloud browser can sign in to the same site for you on later visits. It doesn't work everywhere: Anthropic's Dec 18, 2026 changelog entry says that some logins can't be saved, including many banks and single sign-on providers. The feature, called saved logins, was announced as a beta for individual accounts, rolling out gradually on Pro, Max, and Ultra plans in the US.